**How the `cma-sandboxes` Helm chart runs Claude Managed Agents sessions**

Claude Managed Agents is in beta on the Claude API and on Claude Platform on AWS, under the beta header `managed-agents-2026-04-01`. One way to self-host its sandboxes is the sandbox-per-session pattern, in which every session runs in a fresh sandbox. That sandbox can have a filesystem, resource limits and network controls of its own.

For teams that run Kubernetes, Anthropic publishes this pattern as a Helm chart named `cma-sandboxes`, together with its images. The chart works on Google Kubernetes Engine (GKE), Amazon EKS and other clusters. Its central component is the dispatcher, which polls the environment's work queue and gives each session its own pod. Three properties describe those pods.

*Isolation.* A sandbox pod runs under gVisor and sits behind the network policies that the chart installs. Its filesystem and resource limits are its own. The environment key is held by the dispatcher alone, so the sandbox pods don't have it.

*Session affinity.* All messages in one session go to that session's sandbox. When a session has been idle for 30 minutes, its pod stops. That interval is the default of the chart's `sandbox.idleTimeout` setting. The `/workspace` volume outlives the stopped pod and remains until the session ends, and the session's next message starts a pod on that same volume.

*Warm pool.* The chart keeps pods ready in advance for new sessions. The count comes from `sandbox.warmPoolSize`, which defaults to two. GKE is the exception: the chart keeps no warm pool there.